An empty `content` array in the first event of a Claude Messages API stream is expected, because the actual content arrives afterward as a series of content blocks. One or more `message_delta` events come after the blocks, and a single final event ends the sequence. The event that opens the stream with that empty `Message` object is `message_start`, and the one that closes it is `message_stop`.